**Q: Claude keeps wrapping up while my tests are red. Can Claude Code check `npm test` before it's allowed to finish?**

Yes. Add an agent hook on the `Stop` event to your settings file. It spawns a subagent that runs the tests and returns a decision:

```json
{
  "hooks": {
    "Stop": [
      {
        "hooks": [
          {
            "type": "agent",
            "prompt": "Verify that all unit tests pass. Run `npm test` and check the results. $ARGUMENTS",
            "timeout": 120
          }
        ]
      }
    ]
  }
}
```

The `$ARGUMENTS` placeholder inserts the hook's JSON input into the prompt, and `timeout` is in seconds. To let the hook run the tests, add an allow rule such as `Bash(npm test *)`. Agent hooks are experimental, and command hooks are preferred for production workflows.